The Financials pages (21-24) of the initiating-coverage report template, in Anthropic's financial-services repository, call for six charts beyond the two must-have revenue breakdowns by product/segment and by geography. These are a revenue growth trajectory (a line with annotations), gross margin evolution (a line chart), operating margin progression (a waterfall or line), and free cash flow trajectory (a bar and line combo). The remaining two are a multi-panel dashboard of key operating metrics and a scenario comparison that shows Bear, Base and Bull cases as a grouped bar chart.